Mei writes Kotlin in a JetBrains IDE in the morning, switches to VS Code for a front-end fix after lunch, and finishes the day in a terminal. Each time she changes tools, she finds herself typing the same background into a new AI chat: what the bug is, what she tried, which files matter.

Kilo by Anaconda, an AI coding agent powered by Claude, addresses this repetition by running as one agent in four places: VS Code, JetBrains, the CLI (command-line interface) and Kilo Desktop. According to its Claude marketplace listing, sessions and context follow the user between them. The listing puts the result this way: "You describe a task once instead of re-explaining it in every tool." Mei could therefore explain the bug in JetBrains and continue the same task from VS Code or the CLI.